**Reaching `init completed successfully` on Docker Compose**

A log ending in `init completed successfully` marks a passing setup for a Claude Enterprise MCP tunnel on Docker Compose. Only the first host should produce it, because on an added host setup can give the tunnel a second certificate authority (CA) and swap out that host's certificate. In the deployment directory, read the setup token into `API_TOKEN`, export it, and hand it to the `setup` component:

```bash
(
  printf 'Setup token: '; read -rs API_TOKEN; echo
  export API_TOKEN
  docker compose run --rm -T -e API_TOKEN setup </dev/null
)
```

Research preview tunnels qualify from release 3.0.0.